# Worked example: one model listing in three tools

A team lists Claude models with a beta header from three places: a shell script using the `ant` CLI, a Python report, and a Go service. All three are being upgraded to Claude API version `2026-10-21`, which means `ant` 2.0.0, the `anthropic` Python package 2.0.0, and v2 of the Go SDK.

The shell script ran `ant models list --beta "$BETA"`. The `--beta` flag has been removed from the `ant models` commands, so the line moves to the `ant beta:models` group:

```bash
ant beta:models list --beta "$BETA"
```

The Python report called `client.models.list(betas=[beta])`, which is now a `TypeError`. The team's type checker catches it first, and it would do the same for `betas` on `client.models.retrieve()`. A parameter dictionary typed as `anthropic.types.ModelListParams` can no longer hold a `betas` key either. The corrected call is:

```python
page = client.beta.models.list(betas=[beta])
```

The Go service filled in `Betas` on `anthropic.ModelListParams`. That field is gone, as it is from `ModelGetParams`. Both the method path and the struct change:

```go
// Before
page, err := client.Models.List(ctx, anthropic.ModelListParams{
	Betas: []anthropic.AnthropicBeta{beta},
})

// After
page, err := client.Beta.Models.List(ctx, anthropic.BetaModelListParams{
	Betas: []anthropic.AnthropicBeta{beta},
})
```

While in those files, the team checks the script and the Go service for Text Completions, the legacy API that newer models and features don't support. The CLI and the Go SDK have dropped it, along with TypeScript, Java, and Ruby, so whatever they find is rewritten for the Messages API.